The revocation endpoint of Claude Platform OAuth (beta) implements token revocation (RFC 7009) and extends it. Besides a `token`, it takes a `connection_id`, which names the record of a link to your app, or a `user_profile_id`, which names the record in your Claude organization that stands for a customer. A request must carry exactly one of the three. Sending none, or more than one, returns `invalid_request`.